**Q: I'm new to Claude Tag and saw "Bundle Domain" among the beta API endpoints. I assumed it was the web address where a Bundle is hosted. Is that right?**

No. In Claude Tag, a Bundle Domain is a network rule that belongs to a Bundle. The rule either allows or blocks requests, and it applies in the sessions that can use that Bundle.

As an illustration, the sample rule for the beta Get Bundle Domain endpoint of the Claude API has the action `{"type": "allow"}` and lists `example.com` under its `hosts`. To read a rule like that, call `GET /v1/organizations/claude_tag/bundles/{bundle_id}/domains/{domain_id}`, which returns it as a `BetaClaudeTagBundleDomain` object.